**Add Project Tag Value compared with Update Project Tags**

The Claude API's beta Apps endpoints for organizations include two POST operations on tags. They act on different objects and treat existing data in different ways.

| | Add Project Tag Value | Update Project Tags |
|---|---|---|
| Path | `/v1/organizations/apps/project_tag_keys/{project_tag_key_id}/values` | `/v1/organizations/apps/projects/{claude_project_id}/tags` |
| Object changed | A tag key's list of values | The tags on one project |
| Path identifier | `project_tag_key_id` | `claude_project_id` |
| Action | Adds a value | Sets or removes tags |
| Existing data | A value already listed is returned unchanged | Changes are merged into the current tags |

Add Project Tag Value works on the list that belongs to a tag key. Submitting a value that the list already contains alters nothing. That holds for archived values too: an archived value remains archived after the call, which is why callers should check `archived_at` in the response.

Update Project Tags works on a project. It can both set tags and remove them, and it merges the requested changes into whatever tags the project has. Keys left out of the request keep their values. If a project has values for two keys and the request names only one of them, the other key's value is kept.

A project's tags can be read with Get Project Tags, which uses the same path as the update but the GET method:

```
GET /v1/organizations/apps/projects/{claude_project_id}/tags
```

Calling it after an update shows the project's tags with the merged changes in place.